An open-source maintainer publishes Python packages and Rust crates from a Windows PC. She wants an agent to run her builds in a sandbox without getting hold of her publishing passwords.

Anthropic Sandbox Runtime (srt), in its alpha Windows support, has a profile read grant that makes parts of her user profile readable to sandboxed commands. These credential files are protected paths, meaning never granted and explicitly denied to the sandbox group: `.git-credentials`, `.netrc`, `_netrc`, `.pypirc`, `.vault-token`, `.terraformrc`, `.cargo\credentials`, `.cargo\credentials.toml`, `.config\git\credentials`, `.gradle\enterprise\keys.properties` and `.gradle\develocity\keys.properties`. The feed sign-in caches `%LOCALAPPDATA%\.IdentityService` and `%LOCALAPPDATA%\MicrosoftCredentialProvider` are protected as well.

One caution applies to her cargo setup: `config.toml` in the cargo directory stays readable, so a registry token written there rather than in `credentials.toml` is readable to sandboxed commands.